**Q: Zoom Video SDK, Linux. What can I read off a raw video frame?**

Each raw frame is a `YUVRawDataI420` object passed to `onRawDataFrameReceived`. According to the Zoom plugin's Video SDK Linux guide in anthropics/knowledge-work-plugins, its dimensions come from `GetStreamWidth()` and `GetStreamHeight()`, and its three image planes come from `GetYBuffer()`, `GetUBuffer()` and `GetVBuffer()`. An alpha plane is optional and is read with `GetAlphaBuffer()`. The frame also exposes `GetTimeStamp()`, `IsLimitedI420()`, and `GetRotation()`, whose value is 0, 90, 180 or 270.

```cpp
int width = data->GetStreamWidth();
int height = data->GetStreamHeight();
char* yBuffer = data->GetYBuffer();
char* uBuffer = data->GetUBuffer();
char* vBuffer = data->GetVBuffer();
char* alphaBuffer = data->GetAlphaBuffer(); // Optional
unsigned long long timestamp = data->GetTimeStamp();
int rotation = data->GetRotation(); // 0, 90, 180, 270
bool isLimited = data->IsLimitedI420();
```